**Context editing (beta) on Claude Opus 5.6**

Context editing is a beta feature that can clear tool results from a conversation. Claude 5.5 and earlier models receive a warning before the clearing happens; Claude Opus 5.6 receives none. After migrating, verify that your agent saves the results it needs in time, for instance with the memory tool. If it fails to do so, put the tools that return those results in the `exclude_tools` option.